`/brand-voice:discover-brand`, the discovery command of Tribe AI's Brand Voice plugin for Claude Cowork, accepts an optional argument. The command file's front matter gives this hint:

```
argument-hint: "[company name or platforms to search]"
```

If `$ARGUMENTS`, the text typed after the command, includes a company name, Claude is told to use that name for targeted searches. If the user specifies platforms instead, the search for brand materials is limited to those platforms.